An organization's managed settings can be present on a machine and still fail to load, for example because of an I/O error. If that happens and no other admin source provides a policy, Claude Code stops at startup, since continuing would mean running without the policy the unreadable source may hold. Reads denied by the operating system are a separate case and, since v2.1.285, don't trigger this exit. The error printed starts with `Unable to read managed policy settings.` and closes with a line in the form `Detail: <source>: <reason>`, which identifies what failed and why.